Sofia, a design-minded developer, runs two Claude Code mods that each style the background of the Desktop app's Code tab. When the other mod sets its background, her blue panel appears instead.

Her drawing code is the cause. A `ui.render` hook for `{ component: 'Backdrop' }` fires for every mod's backdrop. A `scene`, the name an author gives a backdrop, isn't unique either, because another mod may choose the same one. Her hook needs to confirm both the plugin and the scene, and otherwise pass the event along with `next(e)`:

```javascript
on('ui.render', { component: 'Backdrop' }, async ($, e, next) => {
  if (e.props.plugin !== $.plugin.name || e.props.scene !== 'night-sky') return next(e)
  const { Box, Text } = $.ui.resolve(e)
  return Box({ backgroundColor: 'blue', children: [Text({ children: ['Night sky'] })] })
})
```

This form is for Claude Code v2.1.323 or later; earlier versions use `id` in place of `scene`.